A studio manager at a small animation shop has been given one free Friday for staff development. He needs to know whether a course on AI and creative practice fits into a single working day, and whether his animators will come away with something that shows they finished.

Claude Academy's "AI Fluency for creative work" fits that slot. The course consists of 8 lessons and runs 5 hours, which leaves room in a Friday for breaks and discussion. It contains 1 quiz. Each animator who completes that quiz earns a completion badge, so the manager should tell the team not to stop after the last video. One planning note: the course covers foundational ideas only lightly, and anyone who wants deeper understanding should complete "AI Fluency: Framework & Foundations" before starting.